Sixteen tools make up what Claude can call when working with a user's recorded meetings, calendar events, tasks, scratchpad notes and account details in Wispr Flow. Of these, `get_account_info` is the one for account information, while the other 15 are spread across meetings, the calendar, tasks and notes. All 16 appear on the Claude marketplace listing for the Wispr Flow integration.